**What actually goes in the `except` lists of the Agent Proxy's egress rule? I only run IPv4 rules today.**

Cover both address families. In the NetworkPolicy for the Claude Code self-hosted Agent Proxy pod, list each range to block under `except`, for IPv4 and for IPv6:

```yaml
egress:
  - to:
      - ipBlock:
          cidr: 0.0.0.0/0
          except:
            - <blocked-range>
      - ipBlock:
          cidr: ::/0
          except:
            - <blocked-ipv6-range>
```

Include the cluster's pod ranges and Service ranges, its node addresses, and its API server addresses. Block the cloud metadata address as well, unless the pod's own cloud identity uses it. After you apply the policy, confirm that the proxy's container can't connect to the Kubernetes API, a host in each blocked range, or its own node.